The MyGeotab MCP plugin connects Claude to live fleet data in MyGeotab. Its listing in the Claude marketplace says that it can surface trends in speeding and utilization and answer questions about a fleet in plain language. The listing presents both as part of the user's AI workflow, in which insight is turned into action.